PaperOffice's plugin for Claude goes beyond finding and reading files in a company's PaperOffice account. According to its Claude marketplace listing, Claude can start workflows, send documents to human review, request e-signatures and place legal holds. One of the listing's suggested prompts shows the first of these actions: "Start our approval workflow for the new invoices."